**So the Compliance API never returns message text for API-key traffic, full stop?**

*We build on Claude Console and call the Claude API with a key. I've been telling teammates there's no message content whatsoever.*

You're nearly right, with one exception. For Claude Console workloads, and for Claude API workloads that authenticate with an API key, the Compliance API exposes administrative and resource events through its Activity Feed, the record of who did what and when. Prompt text and model responses from those workloads aren't exposed. The single exception is a flagged message that the Safety Cases API returns. Apart from that case, the Compliance API endpoints that return conversation content serve Claude Enterprise content only.